Thinking depth in the Claude API is controlled in one of two ways: an effort level or a fixed token budget. The effort level, `output_config.effort`, goes with adaptive thinking, where Claude thinks when the request calls for it. The fixed budget is the deprecated route, intended for earlier models that have no adaptive thinking, such as Claude Haiku 4.5. That route is called extended thinking, and its budget field is `budget_tokens`. In Python:

```python
response = client.messages.create(
    model="claude-haiku-4-5-20251001",
    max_tokens=16000,
    thinking={"type": "enabled", "budget_tokens": 10000},
    messages=[{"role": "user", "content": prompt}],
)
```

Claude 4.7 and later models reject this `"enabled"` type.